A finance lead is asked to approve spending on AI coding agents and wants to know by what route the money could come back. Anthropic's 2026 Agentic Coding Trends Report makes a prediction on this point under the label "Economics of software development shift." It expects the total cost of ownership of software development to decrease, and it gives three reasons: agents augment engineer capacity, project timelines shorten, and faster time to value improves return on investment. Time to value means how soon a project starts delivering benefit. The finance lead can use these three mechanisms as the headings of his review and ask engineering for evidence on each. He should record the cost decrease as Anthropic's forecast, part of Trend 6 in the report.